**Developer role: the credential floor for the ZDR eligibility check**

The developer role, or a higher one, is required of any credential used in Claude Platform's check of which end customers (your own customers) qualify for zero data retention (ZDR). How you obtain that credential depends on where the check runs. On your own machine, it comes from CLI sign-in. A workload instead presents a Workload Identity Federation token carrying the `workspace:developer` scope.